A developer hardening a remote-access server wants to know where code tends to run sooner than intended, so he knows what to expect from an audit.

While walking forward from entry points, the Claude Security plugin's Early Reachability Audit has Claude check these patterns:

- dispatch tables that register handlers for all states and leave state checking to each handler
- cryptographic parsing of attacker-supplied material (certificate chains, tickets, signatures) before any identity is established
- resumption and fast-path machinery that runs application-adjacent code before full authentication completes
- unauthenticated control or diagnostic messages multiplexed into an otherwise authenticated channel
- error paths that format, reflect or log attacker input pre-authentication
- session objects allocated and mutated for unauthenticated peers, which is state buildup before identity

Matching a pattern is not proof. The audit still requires the actual code path to be traced from the entry point and recorded.